A finance analyst's monthly deck has a comparison grid that changes every cycle: a department gets added, an old quarter drops off, header cells need joining and figures need retyping. He asks whether Claude has tools for that level of table work.

The Zoho Show plugin in the Claude marketplace includes eight slide table tools, each prefixed `createSdkPresentationSlideTable`:

```
createSdkPresentationSlideTableDeletecolumns
createSdkPresentationSlideTableDeleterows
createSdkPresentationSlideTableEditcelltext
createSdkPresentationSlideTableInsertcolumns
createSdkPresentationSlideTableInsertrows
createSdkPresentationSlideTableMergecells
createSdkPresentationSlideTableSetcelltext
createSdkPresentationSlideTableUnmergecells
```

By name, they cover inserting and deleting both rows and columns, merging and unmerging cells, and setting or editing cell text. His added department, dropped quarter, joined headers and new figures each line up with one of these Zoho Show tools.